**Q: Which states am I supposed to spec for a component? I usually do default and hover, then run out of ideas.**

The `design-handoff` skill from the design plugin in Anthropic's anthropics/knowledge-work-plugins repository answers this with its third principle, "Show all states". It names seven states to specify in a developer handoff: default, hover, active, disabled, loading, error and empty. With default and hover already done, you have five left to describe. The skill's output template gives samples of how a state can be written, such as a CTA button in the loading state showing "Spinner, disabled", or a form in the error state showing "Red border, error message below".